**Removing all multiagent configuration from an agent**

To drop an agent's delegation setup completely in the Claude Managed Agents beta, leaving the field out of the update isn't enough, because omitted fields are preserved. The request needs an explicit null. Rust code calls `.multiagent(Nullable::Null)`, Java code calls `.multiagent(Optional.empty())`, and C# code assigns `Multiagent = null`. Ruby passes `multiagent: nil`, TypeScript passes `multiagent: null`, and Python passes `multiagent=None`. All of these correspond to one JSON field in the update body:

```json
{"multiagent": null}
```